**Q: Just checking: the cwc-long-running-agents config commits for me when a session ends?**

Yes. The hook `.claude/hooks/commit-on-stop.sh` in Anthropic's anthropics/cwc-long-running-agents repository makes a commit at the end of every session. It is one of the example long-running agent primitives that the repository's `claude-code-config` directory implements as native Claude Code hooks, alongside `kill-switch.sh`, `steer.sh`, `track-read.sh` and `verify-gate.sh`. To use it, copy the `.claude/` folder into your project and make the hook scripts executable. The config requires `bash`, `git` and `python3`; its hooks parse JSON via python3 and silently no-op when python3 is absent.